Gareth builds an internal report on the identity providers that his organization has registered with Anthropic. One column shows whether Anthropic is fetching each provider's signing keys, and a few rows come back empty. He wants to know whether those rows signal trouble.

The column draws on `poll_status`, a read-only attribute of the `anthropic_federation_issuer` resource in the Anthropic Terraform provider (public beta). It gives the live state of Anthropic's JWKS (JSON Web Key Set) polling for the issuer. It is populated on both single-issuer retrieval and list responses, and archived issuers are included.

An empty value has ordinary explanations. `poll_status` is typically null in three cases: for inline-key issuers, which have no polling; when poll status is temporarily unavailable; and when polling has not started yet. Gareth can begin by checking whether the empty rows use `jwks.inline`.